**Which requests need the beta header**

A radio show-notes generator has two kinds of traffic: jobs that stations will pay for themselves, and internal demos that the company funds. The developer is unsure how many call sites must opt in to something new.

Charging the stations is Linked billing, which is in beta on the Claude API and bills requests to a customer's Claude organization. Its beta header is `user-profiles-billing-2026-10-01`. The rule depends on one field: only requests that send `billing_policy` need the header. In the generator's code, any call that includes `billing_policy` must carry `user-profiles-billing-2026-10-01`, and calls without that field, such as the demo jobs, can go out without it. Since parameters and behavior can change during the beta, keeping the header and the field together in one code path makes later updates simpler.